**How to run async tools on a Claude message thread**

This procedure applies to the Messages API's message threads beta, which needs the `message-threads-2026-08-12` beta header on every request of a thread. A thread stores the conversation server-side. An async tool is one whose call can finish later; the outcome sent afterwards is its *late result*.

1. **Put the wait tool in the create request.** The wait tool used with async tools has to be declared on the request that carries `"thread": {"type": "create"}`. You cannot add it afterwards on the same thread, because a continue request can't send `tools`; including that field is a 400.

2. **Keep your own copy of the conversation.** The API offers no way to read a thread, and replay depends on your history.

3. **Place a late result at the front.** Send it with `"thread": {"type": "continue", "previous_message_id": "<previous response id>"}`. The result belongs in the first message of that request, ahead of any text in that message.

4. **Catch the 404.** Wrap every send of a late result in handling for the error code `thread_not_found`, found at `error.details.error_code`. Recent use of the thread is no guarantee against it.

5. **Replay with the result included.** Build a fresh create request from your copy: full `messages`, `system` and `tools`, plus the result. A create request takes every result that a threadless request would take.

6. **Leave the handler in place.** The replacement thread can expire as well, and on some threads each request carrying a later result hits the same 404 again.